**Scrolling, line limits and clipping in a mod**

Authors of Claude Code mods who want overflow set to scroll, a maximum number of lines, or clipping as the wrap setting have had options for each since Claude Code 2.1.326. Scrolling is set on the mod's `Box` with `overflowX="scroll"`. The line limit and the clipping are set on the mod's `Text`, through `maxLines` and `wrap="clip"` respectively.